**Q: How do I keep outsiders out of our Sign in with Claude app while letting all our Console members in?**

Use **Who can link** on the OAuth app's **Settings** tab in the Claude Console. Select your organization and save. An app for members of your Claude Console organization needs no review, so the status reads **Active** after that. Here **Active** covers members only, and nobody else can sign in.

Think ahead if the app might go public one day. Opening it to other people later can stop your members from signing in until Anthropic approves it. Sign in with Claude is a beta service, and its behavior can change.